A computer science student named Tunde has been asking Claude questions about his coursework on a no-cost account. Now he wants help inside his own programming projects and would like to hand off longer tasks, and he needs to know whether his current account covers that.

In the Claude apps, availability depends on the feature. Chat is available on all plans, including Free, which explains why his questions have worked so far. Claude Code and Claude Cowork are available on Pro, Max, Ultra, Team, and Enterprise, and Free is not on that list.

To use Claude Code or Claude Cowork, Tunde needs one of those five plans. If Chat is all he wants, the Free plan already includes it.